**I've always understood that the Claude API drops thinking from previous turns automatically. Is that still true on the newer models?**

That belief holds only for older models. When a request doesn't include `clear_thinking_20251015`, the context editing strategy that manages `thinking` blocks from earlier assistant turns, these models keep all prior thinking by default:

- Claude Opus 4.5 and later
- Claude Sonnet 4.6 and later
- Claude Haiku 5.5 and later
- All Fable and Mythos models

The cutoff version differs by model class, so check the class as well as the number. If you want earlier thinking cleared on one of these models to save context space, add the `clear_thinking_20251015` strategy to override the default. It is part of context editing, which is in beta and needs the header `context-management-2025-06-27`.